Moving traffic to a freshly created workspace is the only route on Claude Platform for getting off a key you've already attached. The new workspace can have another key or none, while the original one keeps the key it has. Claude Enterprise offers no comparable route inside an organization. Both outcomes follow from one rule of customer-managed encryption keys (CMEK): neither a workspace nor an organization can swap its key or return to running without one.